# Code Review: A Telemetry Destination Status Script for Claude Platform on AWS

The pull request adds a bash script that reads one telemetry destination, an OTLP/HTTP endpoint that receives OpenTelemetry spans, on Claude Platform on AWS. The author wants its configuration, state, and latest delivery results. Here is the submitted command.

```bash
curl https://aws-external-anthropic.$AWS_REGION.api.aws/v1/organizations/telemetry_destinations/$DESTINATION_ID \
    -H 'anthropic-version: 2026-10-21' \
    --aws-sigv4 "aws:amz:$AWS_REGION:aws-external-anthropic" \
    --user "$AWS_ACCESS_KEY_ID:$AWS_SECRET_ACCESS_KEY" \
    -H "x-amz-security-token: $AWS_SESSION_TOKEN" \
    -H "anthropic-workspace-id: $ANTHROPIC_AWS_WORKSPACE_ID"
```

**Endpoint choice: correct.** Retrieve a Telemetry Destination, `GET /v1/organizations/telemetry_destinations/{destination_id}`, returns all three things that the author asked for in one response.

**Signing: correct.** Claude Platform on AWS uses SigV4 for this request. The `--aws-sigv4` flag names the region and `aws-external-anthropic`, `--user` supplies the access key ID and secret access key, and `x-amz-security-token` carries the session token. `$AWS_REGION` appears in both the host and the signing string, so one variable keeps them consistent.

**Workspace header: keep it.** The AWS form of the request sends `anthropic-workspace-id`, filled here from `ANTHROPIC_AWS_WORKSPACE_ID`.

**Version header: fine.** `anthropic-version` is optional on this endpoint, and `2026-10-21` is the value that the request sends.

**Requested change: document `DESTINATION_ID`.** The script's usage text calls this argument "the destination". The only path parameter, `destination_id`, is the destination's ID string, which looks like `tdst_...`. The response has a separate `display_name` field, and a teammate could pass that by mistake. Please say in the usage text that the script expects the `tdst_...` ID.

Approved once the usage text is updated.